A beekeeping advice app, written in Go, answers questions about hive treatments. Now and then Claude declines a question, and the app shows the user an unhelpful answer card with no hint of what happened.

The Claude Go SDK marks this case on the response itself. Every response has a stop reason in `resp.StopReason`, and a declined request carries the value `anthropic.StopReasonRefusal`. Such a response also includes `StopDetails`, a structured object with a `Category` and an `Explanation`. Branching on the stop reason lets the app replace the answer card with a proper notice and record why the request was declined.

```go
if resp.StopReason == anthropic.StopReasonRefusal {
    fmt.Println("Category:", resp.StopDetails.Category)
    fmt.Println("Explanation:", resp.StopDetails.Explanation)
}
```

The check comes first because a refusal stop reason is the condition under which `StopDetails` is included.